Support staff at a print-on-demand shop browse Claude message batches in a .NET back-office window with a "Load more" button. Nothing beyond the visible rows should be fetched until someone clicks, and the button should disappear when the list ends.

Manual pagination in the Anthropic C# SDK matches this design, since the code handles one page at a time and requests the next one itself. `page.Items` holds the current page's items, `page.HasNext()` reports whether another page exists, and `page.Next()` fetches it.

```csharp
var page = await client.Messages.Batches.List();
foreach (var item in page.Items)
{
    Console.WriteLine(item);
}

// When "Load more" is clicked
if (page.HasNext())
{
    page = await page.Next();
}
```

After the click, the window adds the new `page.Items` as rows and hides the button once `HasNext()` is false. The alternative, `Paginate`, fetches more pages automatically as it iterates through all results.